Users of a homework-tutoring app pick their Claude model from a dropdown. The developer keeps a hand-edited table saying which models may search the web or run code, and the table goes stale whenever he forgets to update it.

For those two abilities, the Models API on Claude Platform can replace the table. It lets an application check from code whether a model accepts web search or code execution, so the app can decide which entries to put in `tools` for the model a student selected.

He should not assume that one answer covers everything. Model support for an Anthropic-provided tool depends on the tool and also on its version, the dated part of a `type` such as `web_search_20260209`. Each tool's own page gives its model compatibility, and that is where to look for the other tools.